Six kinds of content block delta exist in the Claude API's beta Messages API, named for text, input JSON, citations, thinking, signature and compaction. Their types, in the same order, are `BetaTextDelta`, `BetaInputJSONDelta`, `BetaCitationsDelta`, `BetaThinkingDelta`, `BetaSignatureDelta` and `BetaCompactionContentBlockDelta`. The beta reference gathers all six into a single union, `BetaRawContentBlockDelta`.